Top Etsy listings can share tags that are absent from a seller's own listing. A seller who wants to know which ones are missing, which tags competitors use, or how their tags compare with those of top listings can turn to Competitor Shop Tracker for Etsy, a plugin for Claude. The skill in that plugin that identifies these shared but unused tags is find-tag-gaps.